Five activities make up the 90 minutes of an Anthropic workshop on defending with Claude. Participants look at what changed, including attackers' use of AI agents, the reasons Anthropic says patches are now followed by working attacks within hours, and the abilities and limits of AI for defenders. They then inventory their systems, draft a threat model, find and fix a flaw, and plan an incident's first hour. This is the agenda of "Cyber at the Frontier, Level 1."